**At what point does the unloaded-comment message stop being my problem and need Anthropic?**

After a reload fails to remove it. If the Security posture page in claude.ai still says "This attestation may have a comment that couldn't be loaded." once you have reloaded, contact your Anthropic account team. Keep the attestation uncleared in the meantime: clearing permanently deletes any comment on it and might not end the message.

One check helps narrow the cause. Ask another member who can attest whether the message shows for them too. A load failure on your side might not affect that member, whereas a stored comment that cannot load gives every member the message, because the page loads the organization's comments together.